**`format_results` in the Pinecone RAG tutorial**

`format_results` is a Python helper in the Claude Cookbook's Pinecone RAG tutorial (February 18, 2024, written for claude-2.1) that puts retrieved documents into a search template the tutorial says Claude was trained with. Each string becomes an `<item index="N">` element, numbered from 1, with the text inside `<page_content>`. Newlines join the items, and `<search_results></search_results>` tags wrap the whole set.

```python
def format_results(extracted: list[str]) -> str:
    result = "\n".join(
        [
            f'<item index="{i + 1}">\n<page_content>\n{r}\n</page_content>\n</item>'
            for i, r in enumerate(extracted)
        ]
    )
    return f"\n<search_results>\n{result}\n</search_results>"
```